An owner who prefers Notion or Canva but has not connected it receives the payroll run sheet as the visual HTML artifact, along with a statement that the missing connection is the reason. With the connectors in place, Notion gets a page in a named destination without overwriting, and Canva gets a fresh Canva Doc per run, dated in its name, in which tables become lists. Owners with a docx or md preference get a DOCX or markdown file. These delivery rules belong to the payroll-prep skill in Anthropic's small-business plugin.